A language-tutoring app grades Claude's corrections of student essays, but its scoring script throws the responses away. To see what went wrong on low-scoring essays, a developer wrote a second script that sends the same essays to Claude again and saves the conversations. Now she is puzzled: a case marked as failed has a saved transcript that looks perfectly fine.

The two scripts produced two different samples. The grade describes one model call, and the transcript records another. In an eval used for `/claude-api hillclimb`, the flow that improves an app by reading failures and rerunning a fixed eval, the transcript and the score for a case must come from the same model call.

She should drop the second script and have the eval runner save the full transcript at the moment it makes the call that gets graded, stored with that case's grade.